Developers who want to study reliable tool calls, parallel and streamed tool calls, the tools that Anthropic provides and the costs of tool-heavy requests can find all four subjects in one place. A Claude Academy course at academy.claude.com takes them in that order and finishes with a quiz and next steps. The title to look for is "Tool use with the Messages API".